# Briefing: API Key Limit Errors in the Claude API

The Claude API defines two error codes for reaching a limit on active API keys. Both arrive with HTTP status 400, so the status alone does not say which limit was hit. The `error_code` value does.

**Organization limit.** The code `org_api_key_limit_exceeded` means that the organization has reached its limit of active API keys. The error's `details` field holds an `OrgAPIKeyLimitExceededErrorDetails` object, whose one listed field repeats the code:

```json
{ "error_code": "org_api_key_limit_exceeded" }
```

**Workspace limit.** The code `workspace_api_key_limit_exceeded` means that the workspace has reached its limit of active API keys. Here `details` is a `WorkspaceAPIKeyLimitExceededErrorDetails` object:

```json
{ "error_code": "workspace_api_key_limit_exceeded" }
```

**What error handling should check.** Because the two errors share status 400, a client that needs to tell them apart compares the `error_code` string. The prefix gives the scope: `org_` points to the organization and `workspace_` points to the workspace. The same string appears both as the error's `error_code` and inside the `details` object.

**Seeing which keys exist.** The operation for listing keys is List API Keys, a GET request to the base path of the organization's API key endpoints, with no key ID in the URL:

```
GET /v1/organizations/api_keys
```

Both limits are stated in terms of active API keys.